**`stop_details` now appears even on responses that finished normally. Expected?**

*A teammate turned on some beta for long Claude outputs, and my snapshot tests broke. What did we opt into?*

If your requests now enable Resumable Messages, the beta whose header is `resumption-2026-10-08`, the change is expected. With that feature enabled, every response has `stop_details`, including the ones that never pause, so update your snapshots to include the field. Your tests should also allow for a pause in both modes, because a request can pause whether or not it streams.

As for what you opted into: Resumable Messages is a beta feature. It is provided under your agreement with Anthropic, such as the Commercial Terms of Service, and the Beta Services section of the Service Specific Terms.